**How do I know my SKILL.md is done?**

SKILL.md is the required file in every Claude skill. The skill-creator guide, kept in the plugin-dev plugin of anthropics/claude-plugins-official, says to complete it by answering three questions:

1. What is the purpose of the skill, in a few sentences?
2. When should the skill be used?
3. In practice, how should Claude use the skill?

The third answer carries an extra requirement. All the reusable skill contents developed for the skill, meaning its scripts, references and assets, should be referenced there so that Claude knows how to use them.